To gather the scorecard evidence on a single candidate and then log the outcome in Greenhouse, a recruiter working in Claude can use the Greenhouse plugin's candidate-debrief skill. The decision comes from the user: the skill takes what the user states and saves it as a note or a stage move. Nothing is recorded until the user has confirmed it. The evidence brief itself is drawn from Greenhouse scorecards.